**Q: I noticed that whenever Claude Code fetches a web page, there's a call to `api.anthropic.com` first. What is that? Is it passing along the whole link?**

You're seeing the WebFetch domain safety check. WebFetch is the Claude Code tool that retrieves URLs, and before fetching one it sends the requested hostname to `api.anthropic.com`, where it is compared against a safety blocklist that Anthropic maintains.

Only the hostname is sent. For `https://example.com/docs/setup`, the check sends `example.com`; the full URL, the path and the page contents are not part of it. The check is on by default for every model provider, and `skipWebFetchPreflight: true` in settings disables it.